**Second attempt at tunnel setup**

*Claude Enterprise MCP tunnel. First setup went badly. Is a rerun allowed?*

Yes. Running setup again is a recognized repair for an MCP tunnel in Claude Enterprise, and the [Setup repairs](https://platform.claude.com/docs/en/agents-and-tools/mcp-tunnels/claude-enterprise/repairs) page covers it.

If the setup component creates your certificates, check two things first. The setup token, which lets that component manage the tunnel's certificate authorities (CAs), lasts only 1 or 7 days, and an Owner revokes it after setup, so yours may no longer be valid. Owners create setup tokens in claude.ai. Also, a tunnel allows 2 unrevoked CAs, and setup can fail at that limit. Revoking an unused CA is the other repair on that page.